**Exact label format for a Cloud KMS key used with Claude? Name and value, please.**

A Google Cloud KMS key used for customer-managed encryption keys (CMEK) needs Anthropic's organization label. The label's name is `anthropic-org-<ORGANIZATION_UUID>`, and its value is `true`:

```text
anthropic-org-<ORGANIZATION_UUID>=true
```

Replace `<ORGANIZATION_UUID>` with your Anthropic organization ID, which is the UUID without the `org_` prefix, written in lowercase. You can copy the ID from the Organization settings page in the Claude Console, or from **Organization and access** under **Organization settings** in claude.ai.

This label is mandatory. Verification fails for a key that doesn't carry it with the value `true`, so set it before you add the key in Claude.